# Briefing for reviewers: what a dcf-model workbook should contain

Anthropic's anthropics/financial-services repository states that its agents draft analyst work product for review by a qualified professional. A reviewer who receives a discounted cash flow model built with the repository's dcf-model skill can check it against several requirements that the skill sets for Claude.

**Documented inputs.** Every hardcoded value should carry a cell comment following the pattern "Source: [System/Document], [Date], [Reference], [URL if applicable]". The skill's examples are:

```csv
Item,Source Comment
Stock price,Source: Market data script 2025-10-12 Close price
Shares outstanding,Source: 10-K FY2024 Page 45 Note 12
Historical revenue,Source: 10-K FY2024 Page 32 Consolidated Statements
Beta,Source: Market data script 2025-10-12 5-year monthly beta
Consensus estimates,Source: Management guidance Q3 2024 earnings call
```

**Complete scenario assumptions.** Under the skill's template, the Bear, Base and Bull blocks should each show five yearly figures (FY1 to FY5) for Revenue Growth (%) and five for EBIT Margin (%). Terminal Growth appears once per block, as does WACC, the discount rate.

**Sensitivity tables that already work.** The tables should be plain grids of regular cell formulas. The skill rules out Excel's Data Table feature, which depends on manual intervention and cannot be automated through openpyxl, the Python library used for standalone files. If opening the workbook leaves the reviewer with a manual step before the tables show values, the requirement has not been met.

**A center cell that reconciles.** The middle cell of the 5×5 grid represents the base case. It should be bold with a medium-blue `#BDD7EE` fill, and its value must equal the implied share price reported in the valuation summary. Comparing those two numbers is a direct check of the table against the main calculation.